A junior equity research associate has filled in a company's income statement, balance sheet and cash flow statement. Each tab looks right alone, but she cannot tell whether the three agree with one another.

The 3-statement-model skill, part of the model-builder agent plugin in Anthropic's financial-services GitHub repository, has Claude run four cross-statement integrity checks after validating the individual sheets. They confirm that the statements are properly integrated, and each must equal zero:

- Balance sheet balance: Assets − Liabilities − Equity
- Cash tie-out: cash flow (CF) Ending Cash − balance sheet (BS) Cash
- Net income link: income statement (IS) Net Income − CF Starting Net Income
- Retained earnings (RE): Prior RE + Net Income − Dividends − BS Ending RE

The retained earnings check is adjusted for stock-based compensation (SBC) or other items as needed.